**Why old approvals stopped working overnight**

Tomasz, an accountant, opens Claude Desktop on 3P (third-party) and finds that connectors he approved months ago are asking again, even for simple lookups. His weekly scheduled report also no longer reuses his earlier approval.

His administrator turned off `mcpPersistentAlwaysAllowEnabled` ("Allow persistent tool approvals"), the key that offers "Always allow" for MCP tools. With that key off, approvals saved in the Claude tab no longer apply, and even the read-only tools of known connectors ask. Scheduled tasks reuse no approvals unless `mcpScheduledTaskApprovalLifetimeDays` is set to 1 or more, so the administrator can set that key to help Tomasz's report.

A developer colleague working in Code may see fewer prompts, because hooks and user or project allow rules still apply there while `mcpPersistentAlwaysAllowEnabled` is off.